**How does `ant` prove who I am on Claude Platform on AWS? I don't see anywhere to type AWS credentials.**

You usually don't type any. With Claude Platform on AWS selected (`ant` 1.42.0 or later, newer for `ant apply`), Anthropic's `ant` CLI signs each request with SigV4, the AWS request-signing scheme, using whatever the AWS default credential chain finds. That can be a profile named in `AWS_PROFILE`, an SSO session, keys in environment variables or a role.

```sh
export AWS_REGION="<region>"
export ANTHROPIC_AWS_WORKSPACE_ID="<workspace-id>"
export AWS_PROFILE="<aws-profile>"
ant models list
```

The other route is an API key generated in the AWS Console. Put it in `ANTHROPIC_AWS_API_KEY` or pipe it to `--aws-api-key-stdin`. Don't confuse that variable with `ANTHROPIC_API_KEY`, which outranks the AWS settings and should be unset. `ant auth login` doesn't apply on this platform.